On Monday morning a sales development representative faces far more names than he can reach in a week. He needs to narrow them to the people worth contacting first and put those people in a sensible order.

With the Common Room connector for Claude, he can do both. Its Claude marketplace listing states that the connector filters and sorts contacts by segment, role, lead score or website visits. Filtering removes the contacts that don't match, and sorting ranks the ones that remain. He might ask Claude to keep only the contacts in one segment whose role is head of engineering, then sort them by lead score. For a different view, he could request a sort by website visits instead. The four listed criteria are segment, role, lead score and website visits.